A developer on a sports-coaching startup wants to preallocate memory for incoming meeting frames, whatever resolution a player's camera sends. He needs one rule that turns width and height into a byte count, plus the order in which the parts sit.

Frames from the Zoom Windows Meeting SDK use YUV420 (I420), with a full-resolution brightness plane (Y) and two color planes (U and V). Each color plane has half the width and half the height, so it takes a quarter of the bytes. The raw video capture guide in the Zoom plugin for Claude gives these sizes:

```cpp
size_t ySize = width * height;
size_t uSize = (width / 2) * (height / 2);  // width * height / 4
size_t vSize = (width / 2) * (height / 2);  // width * height / 4
size_t totalSize = ySize + uSize + vSize;   // width * height * 1.5
```

One full plane plus two quarters adds up to `width * height * 1.5` bytes. The planes are laid out Y first, then U, then V.